The error tool result "Tool execution was interrupted before completion. Please retry." appears on each pending tool call of a Claude Managed Agents (beta) subagent thread that was interrupted while blocked on `requires_action`. With it comes a re-emitted `session.thread_status_idle` event whose stop reason is `end_turn`, produced without any model sampling. The trigger for this sequence is a `user.interrupt` event aimed at the blocked thread.